A film-festival organizer's only developer has an idea for a helper that sorts submissions and drafts screening schedules on Anthropic's servers. Facing an empty project, she doesn't know which setup decisions come first and would prefer to be asked questions than to guess.

The surface that fits is Claude Managed Agents (beta), which offers server-managed stateful agents with Anthropic-hosted tool execution, persistent agent configs and per-session sandboxes. For getting started, the `claude-api` skill includes an onboarding flow: an interview-driven walkthrough for setting up a new Managed Agent. The skill is an open-source Agent Skill bundled with Claude Code and installable from the Anthropic skills repository.

She starts the interview with this subcommand:

```text
/claude-api managed-agents-onboard
```

The skill's Managed Agents documentation covers Python, TypeScript, C#, Go, Java, PHP, Ruby and cURL for the code that follows.